Two sisters planning a family reunion both use Claude for Android to draft invitations and add dates to their calendars. Noor's phone is newer and comes from a different maker than Layla's, and what they see after tapping Claude's cards doesn't match. Layla assumes she has done something wrong.

The difference may come from the phones. Claude for Android connects to a device's messaging, email, calendar, alarm, timer and map apps through Android's standard sharing system and intent system, and some of these features may vary depending on the specific Android version and device manufacturer. Two people making the same request can therefore have somewhat different experiences. Layla can still edit any content in the app that receives it before sending or saving. If something isn't working at all, she can restart Claude for Android or update it from the Google Play Store.